**Search filters, fetch refuses**

A host missing from a cloud environment's list is treated in two ways at runtime when networking is `limited`. Searching in Claude Managed Agents (beta header `managed-agents-2026-04-01`) carries on, and `web_search` just omits the results from that host. Fetching a URL on that host does not succeed, and the agent gets an error result from `web_fetch`. The list consulted in both cases is `allowed_hosts`, and the fetch error is named `url_not_allowed`.